**Wiring up "Remove" and "File away" buttons**

An escape-room company's staff console shows past runs of its puzzle-hint agent. The design has two buttons beside each run, one to remove it and one to file it away, and the developer assumes that a single call with a flag covers both.

In Claude Managed Agents (beta), these are separate calls. A session is one run of an agent, and the TypeScript SDK offers `client.beta.sessions.delete` and `client.beta.sessions.archive`. Each takes the session ID, a string such as `"sesn_011CZxAbc123Def456"`.

```typescript
import Anthropic from "@anthropic-ai/sdk";

const client = new Anthropic();

async function removeRun(id: string) {
  await client.beta.sessions.delete(id);
}

async function fileAwayRun(id: string) {
  await client.beta.sessions.archive(id);
}
```

Each button gets its own handler and passes along the session ID of its row. To fill the console's rows, `client.beta.sessions.list()` lists sessions.